A developer on a recipe app writes a custom expression to decide which build jobs may call the Claude API. A reviewer spots a dropped slash:

```text
claims.sub.startsWith("repo:acme-corp")
```

This is the `condition` matcher of a Workload Identity Federation (WIF) rule. WIF exchanges a JWT for an Anthropic access token, and `condition` is a Common Expression Language (CEL) expression over the token's `claims`. Without the slash, a `sub` starting with `repo:acme-corp-other/` also evaluates to `true`.

CEL conditions are security boundaries: an expression that is `true` for more inputs than intended grants broader access than intended. Anthropic's guidance is to prefer the static matchers, `subject_prefix`, `audience` and `claims`, when they express the constraint. This one needs no CEL. Setting `subject_prefix` to `repo:acme-corp/*` gives a case-sensitive prefix match on `sub`, slash included. CEL remains the tool for nested, numeric, boolean or complex claims.